**Pre-update checklist for administrators: Claude Desktop v20.12914.0**

Several changes in Claude Desktop v20.12914.0 (2026-12-31) gave existing configuration a new effect in third-party (3P) deployments. Review these four items before devices move to this version.

- [ ] **Allowed browser domains.** Check whether `builtinBrowserDefaultDomainPolicy` is `block`. If so, the release let Claude open any site in `builtinBrowserAllowedDomains`, even one that `allowedEgressHosts` leaves out. Read through the allowed list. For each site that should stay closed, delete it there or add it to `builtinBrowserBlockedDomains`.

- [ ] **Marketplaces that users added.** Plugins from marketplaces added in the Claude tab came to Code sessions on the same computer, with their hooks and programs running there too. Marketplaces added before the update were included, and only some plugins stayed in the Claude tab alone. Limiting marketplaces in Claude Code's managed settings keeps all of them out.

- [ ] **The name of a self-hosted Microsoft 365 server.** A `managedMcpServers` entry named Microsoft 365 or `m365`, also with `-`, `_`, or other capitals, let Claude read mail, calendars, Teams chats, and files in chats and tasks without asking. If Claude should ask, set those tools to `ask` in `toolPolicy`.

- [ ] **Planned reordering of `inferenceModels`.** Putting another model first in this list began to replace most users' earlier picks, also for scheduled tasks on Default model. A newer model of the same family replaced only that family's picks. Projects and Code folders kept a model picked for them, and users could pick again.